# Decision guide: what Claude can reach on disk in Claude Desktop

Claude Desktop v19.39161.1 (2026-12-17) added or changed four features for third-party (3P) deployments that affect files, folders and the sandbox. Each question below ends in the administrator's or the user's decision.

**Is `builtinBrowserEnabled` on?** If so, the built-in browser in the Code tab gained file uploads: Claude can place a file from the computer in a web page's upload field. In Auto mode most uploads happen without a question, and that includes files from outside the session's folder. Set `allowedWorkspaceFolders` if you want to limit which files can go.

**Do you rely on `blockReadsOutsideWorkingDirectories`, with Claude using Anthropic's API directly?** The release changed what it does for shell commands. Claude's file tools still refused reads outside the session's folders. In Auto mode, though, a shell command that may read there no longer asked the person, and Auto mode's safety check made the call.

**Do you require the Code sandbox, and do people on cloud providers want Code Mode?** Code Mode is experimental. Setting `codeModeWithSandboxEnabled` to `true` permits it in that situation, with the trade-off that Claude's scripts run outside the sandbox. The setting defaults to off, so leave it alone if scripts must stay inside. When Claude Code's managed settings also demand a sandbox, enabling Code Mode takes a second step: `sandbox.allowCodeMode` set to `true` there.

**Should a person delete an archived SSH session's folder?** On installs without the Admin Console, these sessions got a Delete folder button. After a confirmation, the host's `WorktreeRemove` hook deletes the folder made by its `WorktreeCreate` hook, with everything inside, so copy out anything needed first.